Blindly resending a message after a failure on an Anthropic Python SDK message thread (beta) risks repeating it in the conversation. A failed `send()` or `stream()` may have left the message on the thread, in which case the retry is an empty `send()`; otherwise the original call is repeated. Open files, generators and changing paths are poor inputs, because retries can resend the entire history, while strings and lists are suitable. The test for a kept message is whether `thread.messages` got longer.

```python
kept = len(thread.messages) > length_before_call
reply = thread.send() if kept else thread.send(message)
```